Every night a language school grades thousands of short essays with the Claude API. Each essay is its own conversation, and all of them begin with the same long rubric in the system prompt. The developer turned on automatic prompt caching, and the cost per essay barely moved.

Automatic caching pays back only inside a single conversation, and these conversations are independent. The fix is an explicit breakpoint: a `cache_control` marker placed on the static system prefix, so the rubric is reused from essay to essay.

Explicit breakpoints fit two cases. One is many independent conversations that share a static prefix, as here. The other is a prefix whose layers change at different rates. In a worked example in Anthropic's cookbook, a single explicit breakpoint on the static system prefix cut cost per task roughly in half across a queue of independent tasks. That result is directional, not guaranteed.